Sometimes a Claude API request that uses `cache_control` for prompt caching misses the cache, and the reason is not obvious. Claude Platform has a feature built for answering that question, called cache diagnostics. Its purpose is to help a developer determine the cause of a cache miss, and it is documented separately from prompt caching itself.